**Q: Our approval letters have to show a reference number and the period that the authorization covers. Does the Prior Authorization Review skill have fields for those?**

It has three, and they belong to approval letter templates only. In the Prior Authorization Review skill, the Claude Code skill for payers in anthropics/healthcare, `[AUTH_NUMBER]` is replaced with the generated authorization number, for example PA-20251207-47392. `[VALID_FROM]` gives the authorization start date and `[VALID_THROUGH]` gives the end date, both in MM/DD/YYYY format. An approval template might use them like this:

```
Authorization number: [AUTH_NUMBER]
Valid from [VALID_FROM] through [VALID_THROUGH]
```

The skill replaces each bracketed placeholder automatically when it generates the letter from your template.